# Choosing an Account or Prospecting Skill in Anthropic's Sales Plugin

The Sales plugin from anthropics/knowledge-work-plugins has nine skills under "Accounts and prospecting". Several refer to the ICP, the ideal customer profile, and to the CRM, the customer relationship management system. Pick by the question at hand.

**You need to understand a company or the people in it.**

- For a company or contact, `account-research` gives an overview, recent news, likely priorities and fit against your ICP.
- To gather what your team already has, `account-context` builds one brief from CRM data, email, docs, transcripts and team chat.
- To see who matters in a deal, `stakeholder-map` shows roles, influence, sentiment, who's missing and your best way in.

**You are ready to reach out.** `draft-outreach` writes a personalized email or a multi-touch sequence. It adds the contact to a sequence when asked.

**A lead has arrived.** If the question is how good it is, `lead-triage` scores an inbound lead or ranks a backlog against your ICP and recommends next actions. If the question is who owns it, `route-lead` decides the owner of an unrouted lead or opportunity and drafts the handoff notes.

**You are planning accounts.** `account-tiering` scores and tiers a list of accounts or your whole book by fit and engagement. `account-plan` builds or refreshes a strategic account plan and syncs key fields to the CRM. `expansion-whitespace` finds expansion plays, with evidence and the opportunities to create.

Any of these skills runs when your request matches it. You can also call one by name with the `/sales:` prefix, in the same form as `/sales:call-summary`.